A mobile engineer at a logistics firm moved the company's driver-training app to a newer version of the Zoom Video SDK, and now the Android project no longer builds cleanly. She wants a short list of places to look before reverting the change.

Build problems after an SDK upgrade are one of the issues covered in the Android troubleshooting guide of the partner-built Zoom plugin, kept in Anthropic's knowledge-work-plugins repository. The guide names four areas of build configuration in two steps. First, recheck dependency conflicts and packaging options. Second, revisit the keep rules and the ABI packaging configuration, meaning the settings for which processor architectures the app is packaged for. She can work through the project's build files in that order: conflicting dependencies, packaging options, keep rules, and then ABI packaging.